**Q: Naming rules for matters in commercial-legal? And can I reuse a name from a matter I already closed?**

Each matter has a slug, a short name written in lowercase with hyphens. The `matter-workspace` skill in the commercial-legal plugin (Anthropic's claude-for-legal repository) gives `acme-msa-2026`, `zenith-renewal` and `vendor-xyz-nda` as examples. On reuse: when you run `/commercial-legal:matter-workspace new <slug>`, the skill tells Claude to confirm first that the slug is not already present in `matters/<slug>/` or in `matters/_archived/<slug>/`. The second path is where closed matters are kept, so an archived name counts as taken. If the slug appears in either place, Claude is to ask you to pick a different one.